# Code review: a weekly skill summary in Python

The function under review takes seven daily rows for one skill, parsed from JSON responses of the Claude API's beta Get Skill Usage endpoint (`GET /v1/organizations/analytics/skills`; Claude Enterprise plan, `read:analytics` scope).

```python
def summarize(daily_rows):
    users = sum(r["distinct_user_count"] for r in daily_rows)
    dollars = sum(int(r["estimated_overage_spend"] or 0) for r in daily_rows)
    return {"users": users, "extra_cost_of_skill_usd": dollars}
```

**Users are over-counted.** `distinct_user_count` is distinct within the requested day, so adding days repeats returning members. A request with `starting_date` and `ending_date` returns an exact distinct count recomputed over the window.

**The unit is wrong.** `estimated_overage_spend` and `attributed_list_price` are decimal strings in the minor unit of `currency`, which is cents for USD: "1250" is $12.50. Fractional cents are possible in `estimated_overage_spend`, so `int()` is unsafe. `currency` is an uppercase ISO-4217 code, always "USD" when either amount is populated and null when both are null.

**`or 0` hides a null.** Both amounts are null when spend reporting is not enabled for the organization and on `office_agent` product cuts dated before 2026-06-18. A real "0" means that no overage spend was attributed, or, for `attributed_list_price`, that attributable usage existed but none went to this skill.

**The label misleads.** Both amounts describe requests or messages that involved the skill, not its incremental cost, because those requests would have cost something without it. Adding the amounts across days is valid, but rollup mode already returns the window's sum.

The revision reads one rollup row:

```python
from decimal import Decimal

def summarize(rollup_row):
    spend = rollup_row["estimated_overage_spend"]
    usd = None if spend is None else Decimal(spend) / 100
    return {"users": rollup_row["distinct_user_count"],
            "estimated_overage_usd": usd}
```